When you review the security of a self-hosted Claude Managed Agents server, include one behavior that is active without being switched on: scripts written by agents can run in the server's process itself, outside every sandbox. Learn how these scripts run on your server as part of that review. The feature responsible is dynamic workflows, and it is on by default.